A startup founder, Aisha, is excited about letting Claude act on Zoom through tool calls and proposes moving everything over, including a backend job that runs identically each time. She asks what could go wrong. The design-mcp-workflow skill in the partner-built Zoom plugin (anthropics/knowledge-work-plugins) names three common mistakes with Zoom MCP, the tool-call route. The first is using MCP for deterministic backend jobs that should stay in REST, which describes her fixed job. The second is treating MCP as a replacement for all API design, which describes her plan to move everything. The third is ignoring client transport support and auth requirements. For a project that needs both tool calls and API code, the skill routes the task as hybrid, to both zoom-mcp and rest-api.